The handler in a wine-club renewal agent checks whether a tool call's name equals "browser," and it never fires. Claude is clearly asking to visit the club's site, but every request falls through to the error branch.

The check is looking at the wrong field. With Claude's browser use tool (`browser_toolset_20260801`), each `tool_use` block places the member tool, meaning the specific action such as `navigate` or `read_page`, in `name`. The word "browser" appears in a separate field, `toolset_name`. A block from claude-opus-5-6 looks like this:

```json
{
  "type": "tool_use",
  "id": "toolu_01NRLabsLyVHZPKxbKvkfSMn",
  "name": "navigate",
  "toolset_name": "browser",
  "input": { "url": "https://example.com/docs" }
}
```

The fix is to confirm that the response's `stop_reason` is `"tool_use"`, recognize browser calls by `"toolset_name": "browser"`, and then choose the action from `name`.